**Changing which known tools Claude has mid-conversation**

An application may know its full tool set up front but want Claude to get some tools only later. On models with preserved thinking, changing `tools` mid-conversation can invalidate thinking, so the first Claude API request lists everything. Tools held for later are marked `defer_loading: true`. When the time comes, a system message names the tool in a `tool_addition` block to offer it, or in a `tool_removal` block to take it away. The request carries `mid-conversation-tool-changes-2026-07-01` or `inline-tools-2026-09-15` as its beta header.